**Q: I left a Claude Science chat alone for a while, and when I came back the dataset seemed to be no longer loaded. Do I need to start the analysis over in a new chat?**

No, carry on in the same chat. When a Claude Science chat is idle, the data loaded in memory may be cleared, which fits what you saw. Claude can load the data again when you continue the chat.

This clearing is a possibility and not a certainty, so after a break you may or may not find the data still in memory. If it is gone, send your next message in that chat and ask Claude to reload the data before going on with the analysis.